**Q: What comes back after I successfully update the Claude Code managed settings configuration? Just an empty 200?**

You get a configuration object back. `POST /v1/organizations/claude_code/managed_settings/configuration` returns a `BetaClaudeCodeManagedSettingsConfiguration`, and an example 200 response looks like this:

```json
{
  "mode": {
    "type": "organization"
  },
  "mode_updated_at": "2019-12-27T18:11:19.117Z",
  "rbac_group_order": [
    "rbac_group_012rppKaSVsmTo6NqRDXQXNF"
  ],
  "rbac_group_order_version": "rbac_group_order_version",
  "type": "claude_code_managed_settings_configuration"
}
```

Here `type` is `"claude_code_managed_settings_configuration"`, and the other fields are `mode`, `mode_updated_at`, `rbac_group_order` (the order of the RBAC, or role-based access control, Groups) and `rbac_group_order_version`. The endpoint is in the beta Claude Code Managed Settings API, available to Claude Enterprise organizations only, and a request without the header `anthropic-beta: ce-claude-code-managed-settings-2026-10-06` returns `404` instead.